**Q: Our journal entries from TRES Finance aren't landing in our ERP the way we expected, and honestly I can't tell whether the problem is before or after the sync. What should I pull?**

Two reports split that question, according to the `tres-report-advisor` skill in the TRES Finance plugin for Claude Code. ERP Pre-Sync (`PRE_SYNC_JOURNAL`) previews journal entries before they sync, and the skill recommends it for finding misconfigured transactions at that stage. ERP Post-Sync (`POST_SYNC_JOURNAL`) is the audit trail of synced entries. Use it to verify what was actually sent to the ERP and to check for failed syncs. The names in parentheses are API types, which let a user or an automation generate each report programmatically.